# Retrieving one Plugin with the Claude Plugins API

The Plugins API lets an organization read its Plugin records over HTTP. Its single-record read is Get Plugin, `GET /v1/organizations/plugins/{plugin_id}`, which looks up one Plugin by ID and returns it as a `BetaPlugin` object.

The only path parameter is `plugin_id`, a string. Plugin IDs begin with the prefix `plugin_`, as in `plugin_01JyHfbRkZvD1gW7oTqXc3Ne`. The prefix matters because a Plugin record contains several other identifiers, and only the `plugin_` one belongs in the path.

Access depends on the kind of organization. Only Claude Enterprise organizations can use the Plugins API. Claude Platform (Claude Console) organizations cannot, and neither can organizations that have HIPAA readiness enabled.

Anthropic's example 200 response shows how a Plugin is identified:

| Field | Example value |
|---|---|
| `id` | `plugin_01JyHfbRkZvD1gW7oTqXc3Ne` |
| `type` | `plugin` |
| `name` | `code-review-helper` |
| `display_name` | `Code Review Helper` |
| `description` | `Reviews pull requests against your team's conventions.` |
| `manifest_version` | `1.2.0` |
| `marketplace_id` | `marketplace_01HxQ3v9KpZ2mTn8RwLc4Ys7` |
| `owner` | `{"type": "organization"}` |

Two naming fields appear side by side: the hyphenated `name` and the capitalized `display_name`. The record also says who created the Plugin through `created_by`, an object holding `email_address`, `type` (`user_actor` in the example) and `user_id`. The timestamps `created_at` and `updated_at` complete the identifying part of the record, each written in a form such as `2026-03-14T09:26:53.589793Z`.